**A sandboxed command in Claude Code just read my `~/.aws` folder, which I thought was hidden. I never changed the credential settings. How?**

Claude Code's Bash sandbox hides locations like `~/.aws` from sandboxed shell commands by default (macOS, Linux, and WSL2, v2.1.341 or later), but three situations can expose an individual location:

- You started Claude Code inside that location.
- You granted write access to it, such as with `--add-dir` or with `filesystem.allowWrite` in your user settings.
- On Linux and WSL2, the location was created or replaced after a command started.

Check those first. If the session runs in Claude Desktop, that's another possible cause, since some Desktop sessions leave the default-hidden locations readable.